`qodo-pr-resolver`, the Qodo plugin's skill for fixing Qodo's pull request review comments in Claude Code, includes safety features. One is oscillation prevention, which detects when a fix would reverse a prior decision. Another is automatic deduplication, which handles findings that repeat across multiple review rounds. The plugin's listing names these two as examples of the skill's safety features.